Hana, a data engineer, had a long Claude Desktop Code session open on an analytics server over SSH. Her admin tightened the rules that morning, yet the session kept working. The next day she resumed it and got a card reading "A required sandbox isn't available".

Her organization had set `sshHostSandboxUnavailable` to `refuse` in Claude Desktop's configuration. Under that value, Claude Code on the host checks the sandbox every time it starts for a session, and if the sandbox isn't available it exits, which produces that card. A session that is already running isn't interrupted and continues until its next start. Resuming a session counts as a start, and so do a scheduled run and a side chat, so any of those would have triggered the check. The server needs a working sandbox before Hana's session can start there.